**Is `unavailable` web fetch's way of saying the website is down?**

No, although the names are easy to mix up. In results from the Claude API's web fetch tool, `unavailable` means an internal error occurred. The code for failing to retrieve content because of an HTTP error is `url_not_accessible`.

Another look-alike pair concerns limits. `too_many_requests` says a rate limit was exceeded. `max_uses_exceeded` says the maximum number of web fetch tool uses was exceeded, the cap that `max_uses` sets on a Messages API tool definition:

```json
{
  "type": "web_fetch_20250910",
  "name": "web_fetch",
  "max_uses": 5
}
```

All four codes arrive in the body of a 200 response, in the `error_code` field of a `web_fetch_tool_result_error`.